Calls to MCP server tools and calls to prebuilt tools (bash, file operations and so on) produce parallel event pairs in Claude Managed Agents (beta). The MCP pair is `agent.mcp_tool_use` and `agent.mcp_tool_result`, and the prebuilt pair is `agent.tool_use` and `agent.tool_result`. How each call was evaluated is recorded on the "use" event in `evaluated_permission`, named `EvaluatedPermission` in the C# and Go SDKs and `evaluatedPermission` in Java and PHP. A second field, `evaluation` (`Evaluation` in C# and Go), is usually present, though not always.